A message thread is append-only, so a summary can't take the place of its earlier turns. This beta Messages API feature (header `message-threads-2026-08-12`) stores a Claude conversation on the server and only adds to it. Compacting such a conversation means starting a new thread from a summary. Write the summary in your own code, then send it as an ordinary message in a request with `"thread": {"type": "create"}`, together with `system` and `tools`.